**Briefing: HyperFrames by HeyGen**

*What it is.* HyperFrames by HeyGen is a connector listed in the Claude marketplace. Its one-line description reads: "Edit videos, build motion effects, hooks and captions with Claude." The marketplace page carries an "Add to Claude" link.

*What the user supplies.* According to HeyGen's marketplace listing, the starting material is the user's own footage. The user brings the video, and the editing work is done on that material.

*What the agents do.* HeyGen says that agents take on two kinds of work. The first is cutting and trimming the footage. The second is adding elements to it, and the listing names four: motion effects, animated titles, hooks and transitions.

*What happens after the first edit.* The user views the edits and can then continue in either of two places. One is Claude, where the user keeps iterating on the edits. The other is HyperFrames' studio, which the user opens in order to fine-tune elements and the timeline manually.

*How the parts fit together.* As HeyGen describes it, the work moves from the user to the agents and back to the user. Footage comes in, agents cut, trim and add effects, and the person reviews the result. Further changes are made through Claude or by hand in the studio.